Two questions about Claude Code mods, the plugin extensions built on `$` calls and hooks, can be checked from the command line as of version 2.1.333. One is whether a mod's `ui.key` hook might take the Enter key in the prompt box. The other is which names a mod writes out when it calls `$.agent.register`, `$.tool.register` or `$.command.register`. Both lists come from running `claude plugin validate`.